A junior associate notices that her client's proposed software name looks somewhat like an existing one. She hopes a tool will tell her the two are different enough so she can move on.

The `clearance` skill in the `ip-legal` plugin of Anthropic's anthropics/claude-for-legal repository is written not to give that answer. It tells Claude to walk the likelihood-of-confusion factors of the applicable circuit, whether du Pont, Polaroid, Sleekcraft or another test, and its instruction is "Flag each; never conclude." The skill never concludes "not confusingly similar." Where something is uncertain, it is to flag the issue, and the attorney decides. After running `/ip-legal:clearance`, the associate will have a factor-by-factor list of flags for the similar name. The judgment on whether confusion is likely stays with a registered trademark attorney.